**`signature`: the encrypted full thinking**

`signature` is a field of the thinking block, the part of a Claude Messages API response that represents Claude's reasoning before its answer. The value is an encrypted copy of the full thinking, and Claude can pick it up in a later turn. A blank `thinking` string does not remove it. This block from `claude-opus-5-6` has hidden text and still has its signature:

```json
{
  "type": "thinking",
  "thinking": "",
  "signature": "EosnCkYICxIMMb3LzNrMu..."
}
```